Plugin authors who want background monitoring in Claude Code gained support for it in version 2.1.105. Arming happens automatically, either when a session starts or on skill invoke. A plugin opts into this through its manifest, where the relevant entry sits at the top level and is the key named `monitors`.